**Checking an environment before reproducing Claude's search scores**

Before trying to reproduce Claude's DeepSearchQA or BrowseComp results on the Messages API, confirm that the Anthropic API key can use the server tools for searching, fetching pages, and running code, named `web_search`, `web_fetch`, and `code_execution`. Next, verify that the interpreter is Python 3.11 or newer and that the `anthropic` package satisfies `anthropic>=0.111.0`. These are the stated prerequisites for the agentic search benchmark harness published in the Claude Cookbook on June 25, 2026.